An internal-tools engineer at a Claude Enterprise organization maintains an export job that collects transcripts of Claude sessions running on employees' machines. Staff have started using Claude in their Chrome browser, and she wonders whether she needs a new credential or a separate integration to pick up those sessions.

Neither is needed. Since September 18, 2026, the Compliance API's local session endpoints also return transcripts of Claude in Chrome sessions. This support is in beta and applies to Claude Enterprise organizations.

Her existing Compliance Access Key works, as long as it has the `read:compliance_user_data` scope. The browser sessions are identified by their `product_surface` value:

```json
"product_surface": "claude_in_chrome"
```

The export job keeps calling the same local session endpoints and learns to handle `claude_in_chrome` as one more surface, for example by labeling those transcripts in its output.